# First requests to the Notion API: headers, an auth check and finding a data source

The `notion-api` skill belongs to the notion plugin in Anthropic's `anthropics/claude-tag-plugins` repository, a collection of plugins that connect @claude to common SaaS services. Its endpoint reference supports a short sequence for getting oriented in a workspace.

**1. Set the base URL and headers.** Every call goes to `https://api.notion.com/v1/` and carries these headers, the last one only when the request has a body:

```
Authorization: Bearer ${NOTION_API_KEY}
Notion-Version: 2025-09-03
Content-Type: application/json
```

For the official documentation, the skill points to `https://developers.notion.com/reference`.

**2. Check authentication.** Call `GET /users/me`. It returns the integration's bot user, which makes it a good sanity check for auth. The related calls are `GET /users`, which lists every person and bot in the workspace and takes `start_cursor` and `page_size`, and `GET /users/{id}`, which returns one user.

**3. See what is accessible.** Send `POST /search`. Leaving out `query` lists all accessible objects, and a `query` is matched against titles only. The body also accepts `filter`, `sort` (a `direction` with `timestamp:"last_edited_time"`), `start_cursor` and `page_size`. This body restricts results to data sources, and `"page"` is the other filter value:

```json
{"filter": {"property": "object", "value": "data_source"}}
```

**4. Get from a database to its schema.** In version 2025-09-03 a database is a container, and each data source inside it owns a schema and rows. `GET /databases/{id}` returns `title`, `description`, `parent`, `is_inline` and `data_sources: [{id, name}]`, with no schema. Take an ID from `data_sources[].id` and call `GET /data_sources/{id}`, which returns `title`, `description`, `properties{}`, `parent` (the database) and `database_parent`.